One operation, one path template and one tag are the figures in the coverage table of `ai-companion.md`, a file in the rest-api skill of the Zoom plugin for Claude from Anthropic's knowledge-work-plugins repository. The only tag listed is Archive, so every endpoint in the inventory falls under that single grouping. These counts describe the Zoom AI Companion API as the plugin mirrors it from the Zoom API Hub OpenAPI document.